**What carries over between requests in a tool loop**

In the Claude Messages API, the request that delivers a tool's result is the earlier request with two messages added. Everything sent the first time is sent again: `model`, `max_tokens`, the user's original message and the `tools` array. A tool definition therefore appears in both bodies with the same three parts, `name`, `description` and `input_schema`:

```json
{
  "name": "get_weather",
  "description": "Get the weather forecast for a city.",
  "input_schema": {
    "type": "object",
    "properties": { "city": { "type": "string" } },
    "required": ["city"]
  }
}
```

The first addition is an `assistant` message whose `content` comes from the first response. For a call made by `claude-opus-5-6`, it looks like this:

```json
{
  "role": "assistant",
  "content": [
    { "type": "thinking", "thinking": "", "signature": "EosnCkYICxIMMb3L" },
    { "type": "tool_use", "id": "toolu_01T1x1fJ34qAmk2tNTrN7Up6",
      "name": "get_weather", "input": { "city": "San Francisco" } }
  ]
}
```

The `thinking` field above is an empty string, which can make the block look disposable. It is not: during tool use the thinking block has to be returned regardless of its empty text. The second addition is a `user` message that holds the tool's result.

Repetition has a cost in input tokens. The later request is billed for four things: the tool definition, the question, the call and the result. In this weather exchange, `usage.input_tokens` read 610 for the opening request and 720 for the follow-up.